Five enterprise deals were unblocked in the first month by a spreadsheet that took 60 minutes to build, Anthropic's case study says. Earlier internal efforts had failed for weeks. Then Franz-Josef Schrepf gave Claude Code the transcripts of internal meetings and asked for a design, and the result was detailed enough to build a business case yet simple enough for customers to experiment with. That spreadsheet, now in daily use on live sales calls, is OpusClip's return-on-investment (ROI) calculator.